Developers who need to start, stop, pause or resume a cloud recording from a web app built on the Zoom Video SDK, or who must check recording status, listen for recording events and handle individual recording consent, can find all of these in one JavaScript guide. That guide, `recording.md`, belongs to the video-sdk skill of the partner-built Zoom plugin for Claude, which is published in the GitHub repository `anthropics/knowledge-work-plugins`.